The sequencing core has delivered a tumor sample split across two lanes, plus a normal sample on one lane, and a lab technician has to describe these files to the pipeline. A collaborator, meanwhile, has only aligned files.

nf-core/sarek, as described in the Bio-Research plugin's reference, reads its inputs from a samplesheet, a CSV file. Starting from FASTQ, the columns are `patient,sample,lane,fastq_1,fastq_2`, and each lane of a sample gets its own row:

```csv
patient,sample,lane,fastq_1,fastq_2
patient1,tumor,L001,/path/to/tumor_L001_R1.fq.gz,/path/to/tumor_L001_R2.fq.gz
patient1,tumor,L002,/path/to/tumor_L002_R1.fq.gz,/path/to/tumor_L002_R2.fq.gz
patient1,normal,L001,/path/to/normal_R1.fq.gz,/path/to/normal_R2.fq.gz
```

The collaborator, starting from BAM or CRAM files, uses a different set of columns, `patient,sample,bam,bai`:

```csv
patient,sample,bam,bai
patient1,tumor,/path/to/tumor.bam,/path/to/tumor.bam.bai
patient1,normal,/path/to/normal.bam,/path/to/normal.bam.bai
```